**Hi! First time configuring this. I copied my teammates out of my address book, so the entries look like `Dana Lee <dana@example.com>`. Can I paste those into the alert list for self-hosted Claude Managed Agents?**

Strip the names first. The list is `mail.recipients` (environment variable `CMA_MAIL__RECIPIENTS`), and each entry must be a plain address with no display name:

```yaml
mail:
  host: smtp.example.com
  from: cma-server@example.com
  recipients:
    - dana@example.com
    - alerts@example.com
```

The setting is required and has no default. Before adding the whole team, note how delivery works: everyone on the list gets every risk detection alert, both the emails about new high-risk sessions and the ones about a paused agent. Each recipient also sees the other addresses.